A teacher who scripts her own quiz generator keeps trimming the output with string slicing, cutting off everything after the marker "END OF QUIZ".

The Claude API's `stop_sequences` parameter makes the model halt there itself. It is an optional array of custom strings, also available in a beta Message Batch request's `params`:

```json
{"stop_sequences": ["END OF QUIZ", "###"]}
```

When the model encounters one of these strings, it stops generating. The response's `stop_reason` is then `"stop_sequence"`, and the response's `stop_sequence` field contains the string that matched, so her script can tell whether `"END OF QUIZ"` or `"###"` ended the text.

If the model finishes its turn naturally without hitting either string, `stop_reason` is `"end_turn"`.